Real browsing is more complex than a company's own tests can replicate, according to Anthropic. What people actually ask for, which sites they open, and the way malicious content turns up in practice all go beyond what internal testing captures. Attackers also keep inventing new kinds of prompt injection, meaning hidden instructions meant to push an AI into harmful actions without the user's knowledge. Anthropic made both points on August 25, 2025, in "Piloting Claude in Chrome," the announcement of its browser extension pilot.